**From one event to a published fingerprint: the chain of checks**

Verifying an event in the Access Transparency transparency log (beta) links three things: the event, a checkpoint and a key. A checkpoint is a signed note giving the log's origin, tree size and Merkle root hash. An inclusion proof from the Compliance API ties an event to such a note:

```json
{
  "type": "transparency_log_inclusion_proof",
  "leaf_index": 7,
  "hashes": ["<base64>", "..."],
  "checkpoint": "<signed note>"
}
```

The first link joins event and checkpoint. The `leaf_index` value is the position you requested, echoed back. The `hashes` array is the audit path, a list of base64 sibling hashes running from leaf to root. You apply it to the event bytes that the Activity Feed gave you, and the result is judged against the `checkpoint` in this same response. That note is the latest signed one and supplies the tree size.

The second link joins checkpoint and key. A matching audit path says little until the note's signature is verified. When the signature check fails, the outcome is a verification failure regardless of which key was involved. Report it to Anthropic support at https://support.claude.com or to your Anthropic account representative.

The third link joins the key to something beyond the API. `GET /v1/compliance/transparency_log/keys` supplies public keys, but appearing in that response does not make a key trustworthy. Anthropic publishes the fingerprint of every checkpoint signing key in a table outside the API, beyond the reach of the serving path. A key held from an earlier response, or pinned by tooling, is checked against that table, and a key that is absent from it is not legitimate.